**Deferral under SEP-3398**

SEP-3398 (Release Cycle Updates), the Model Context Protocol (MCP) process proposal accepted on 2026-10-14, keeps specification release dates fixed and lets scope flex. A SEP, meaning an MCP proposal, that is unfinished at its deadline moves to a later release cycle, and the release date stays where it is. The rationale is that holding a release for incomplete work would make the next release harder to plan. Deferral gives the work another opportunity, and a missed deadline does not count as rejection.